A newly hired customer support lead is asked what the company promised a client last quarter. The answer might be in a Slack thread, a Microsoft 365 file or an internal system, so she searches each one in turn and still isn't sure she found everything.

The Claude Team plan includes enterprise search for this. It is a dedicated search project that gives unified access to an organization's knowledge, searching across Slack, Microsoft 365 and custom connectors. The project comes pre-configured with optimized search instructions, so she doesn't have to write her own. It is also provisioned automatically for all organization members, which includes a new hire like her on a Standard seat.

She can put her question about the client to Claude in that search project instead of repeating it in three tools.